**We're moving releases to a different branch. Can I point my Anthropic directory listing at it without taking the plugin offline?**

Yes. On the plugin's **Settings** tab in the developer portal at claude.ai/directory/manage, edit **Tracked branch or tag**, the field that tells the directory where to look for new versions, and select **Save**. The newest commit at that branch or tag is then scanned as a new version, and the version that's already live stays up.

Two cautions apply. A publish request that is still waiting gets canceled when you make the change. And the branch or tag is locked while the plugin is with a reviewer, so you can't switch it during that time.